**A mistake to avoid: a new agent for every request**

Code that handles incoming requests should start Claude Managed Agents sessions and should not build agents. Agents are persistent, so one made during setup is still there when the thousandth request arrives. A Ruby handler only needs the ID that was saved earlier, which it hands to `client.beta.sessions.create` each time. The call that produced the ID, `client.beta.agents.create`, belongs to setup in production. Below, `stored_agent_id` holds that saved value.

```ruby
session = client.beta.sessions.create(
  agent: stored_agent_id,
  environment_id: environment.id
)
```